`for await` is the auto-paging construct for Claude Admin API lists in the TypeScript SDK. Applied to the result of `client.beta.organization.users.list({ limit: 10 })`, it moves from page to page and yields every member of the Anthropic organization. The Admin API manages the organization itself and does not send messages. TypeScript SDK releases from August 26, 2026 on expose it under `client.beta.organization`.

```typescript
for await (const user of client.beta.organization.users.list({ limit: 10 })) {
  console.log(user.email);
}
```